Marisol maintains a logistics dashboard and runs Claude Code through Google Vertex. Meetings often pull her away for twenty or thirty minutes, and she wants the cached part of her conversation to last longer than five minutes.

Claude Code 2.1.108 (April 14, 2026) added an environment variable for this. `ENABLE_PROMPT_CACHING_1H` opted into a 1-hour prompt cache TTL, the time to live of a cached prompt. It applied on API key, Bedrock, Vertex, and Foundry, so Marisol's Vertex setup qualified. The same release added `FORCE_PROMPT_CACHING_5M`, which forced a 5-minute TTL instead.

A colleague of hers on Bedrock already had `ENABLE_PROMPT_CACHING_1H_BEDROCK` in his shell profile. Version 2.1.108 deprecated that older name but still honored it, so his setup kept working, and `ENABLE_PROMPT_CACHING_1H` was the name to move to.